Before moving a project from a `0.x` release of the Anthropic Python SDK to v1, check which interpreter it runs on. Python 3.9 was the previous minimum and is no longer supported, so the interpreter itself needs an upgrade. This is the one environment change that the v1 migration demands; either major version of Pydantic, v1 or v2, still works. The version to reach is Python 3.10, or any newer release.